**Reference list for `product_surface`**

`product_surface` on a Compliance API local session (Claude Enterprise, run on a user's machine) is a string, or `null` if the product was not recorded. Its values:

- `cowork`, `claude_code`, `claude_science`
- `claude_in_chrome`, the extension's built-in chat
- `office_agents/excel`, `office_agents/powerpoint`, `office_agents/word`, `office_agents/outlook`
- `office_agents/google_docs`, `office_agents/google_sheets`, `office_agents/google_slides`
- `office_agents`, for Claude for Microsoft 365 or a Google add-in when the app was not recorded

Handlers should pass through values they do not recognize and ignore unexpected fields, so that new product surfaces do not break them.